**Q: Getting a 400 now that my history holds summaries from Monday and Tuesday. Also, can the summary sit at its chronological spot?**

The 400 comes from the pair. On-demand compaction on the Claude API (beta `compact-2026-09-04`) permits one `compaction` block per request, and a request carrying more is rejected. Once Tuesday's block has arrived, send that one only and discard Monday's.

On position: the block goes first in `messages`. It starts there on the adopting request, the first one you send after receiving it with the summarized messages removed, and it remains first on every request afterward. It may be an `assistant` message of its own or the first content block of the first kept message.